**An unreviewed edit to a protected file after approval**

Consider this sequence on a pull request governed by Claude Approvals. The author gets an approval, pushes an edit to a protected file afterward, and merges, although no person has reviewed the edit. This is possible whenever the policy in `.claude/approvals.yml` keeps approvals across pushes through the `reuse` key. To close the gap, give the protected file a rule of its own in the policy, so that the approval given before the edit no longer counts.